Yuki's infrastructure team serves Claude Desktop settings from `https://config.example.com`. The response includes an address on a different host, `https://tools.example.net`, and on users' machines that one setting never appears.

In Claude Desktop on third-party (3P) deployments, the team's service is a bootstrap server, and the key in question is labeled "Origin-pinned". For such a key, a URL that the bootstrap server delivers must share the origin of `bootstrapUrl`, or Claude Desktop drops it.

There are three ways forward. Yuki can serve the resource from the same origin as `bootstrapUrl`. She can set `bootstrapOidc`, the key that names the organization's OpenID Connect identity provider for the bootstrap sign-in, because the limit is lifted when that key is set. Or she can place the URL in an MDM profile, the local configuration file or the Enterprise Admin Console, where the origin limit does not apply.